Whose identity does an agent use with an outside service in Claude Managed Agents? When the credentials belong to individual users of a third-party service, you register them once and supply an ID at session creation; the stores that keep them are vaults. When the agent should call an OAuth-protected MCP server as itself, and you want no secret to store, it uses short-lived signed grants known as workload authorization grants.